# A conversation about tuning the advisor mid-session

Two engineers maintain an agent on the Claude Messages API. It uses the advisor tool (beta), in which an executor model consults `claude-opus-5-6` as its advisor, and its history contains thinking blocks.

**Priya:** Halfway through a session I'd like to add `max_tokens` to the advisor definition to shorten the advice. It's one field, so it should be harmless.

**Tomas:** The API counts that as an edit to `tools`. The same goes for changing `model`, `max_uses` or `caching`, or deleting the tool. An edit like that invalidates the thinking blocks we already have in the history.

**Priya:** What would I see?

**Tomas:** If our executor model runs the prefix check, possibly a 400 error.

**Priya:** Can the session be saved?

**Tomas:** Yes. Set `thinking.block_binding.prefix_mismatch_behavior` to `"drop_block"`, and the API discards those thinking blocks. It has to be on the request with the edit and on all requests after it in that conversation. It's a beta setting, so send the `thinking-binding-controls-2026-08-01` header next to `advisor-tool-2026-03-01`.

**Priya:** And the old advice? I can't read it, since it's all `encrypted_content`. I was going to filter those blocks out.

**Tomas:** Leave them. `claude-opus-5-6` returns the `advisor_redacted_result` variant, and we pass the full assistant content back verbatim, `advisor_tool_result` blocks and all. In the next request the server decrypts the advice and renders it into the executor's prompt.

**Priya:** Would a plaintext advisor such as Claude Opus 4.8 need different history handling?

**Tomas:** No, the round trip works the same way for any advisor model. If we ever switch mid-conversation, our code has to handle both variants, the new advisor has to be one our executor accepts, and the switch is another edit to `tools`.